Nobody looks at a tool call that server evaluation lets through in the Claude Managed Agents beta, and what the call does may be impossible to undo. That is the limit of the `auto` permission policy, which is no human checkpoint. Guaranteed review before execution comes from a different setting on the tool in question, `always_ask`, shown here as a Python `configs` entry:

```python
{"name": "bash", "permission_policy": {"type": "always_ask"}}
```